An invoicing app has a "Connect your Claude account" button, and a customer's finance lead clicks it months after the company first connected. The developer assumed that the callback handler could always treat the result as a brand-new link.

Linked billing, a beta feature for the Claude API, calls this approving again: you send a customer to approve for a user profile that already has a connection to their Claude organization. What the code exchange does depends on the connection's scopes and the new approval's scopes:

- `billing:attribution` again returns the same connection ID and a new access token.
- `billing:attribution offline_access` again returns `invalid_grant` and leaves the connection as it was.
- Other scopes end the earlier connection and its OAuth tokens and make a new connection with a new ID.

The handler needs a branch for each of the three outcomes.